A real-estate listing generator trades its cloud identity token for Claude API access in a workspace called "listings". The trade is refused even though the request names the right workspace. The developer also wants to know whose limits and usage totals these calls will count against.

Both answers come from how Workload Identity Federation ties a token to a workspace. The exchange fails if the service account, the non-human identity the token acts as, is not a member of the token's workspace. Service accounts belong to the default workspace automatically and must be added to others, so the developer should add this one to "listings".

After that, the federated token behaves like an API key in these respects: it follows its workspace's rate limits and usage attribution. The generator's calls are therefore limited by, and attributed to, "listings".